Lena's team guards its Windows coding sessions with two checks that run before Claude uses a tool: one shell script ending in `.sh` and one written for PowerShell. After an update, Claude's tool calls were blocked, even harmless ones.

These checks are hooks, and Claude Desktop v20.24353.0 (2027-01-05) changed how they work in Code on Windows. A hook that is a `.sh` file needed Git Bash from that release. Without Git Bash the hook doesn't run, and a `PreToolUse` hook blocks its tool call, which matches what Lena saw.

The order of the repair matters. First she sets `shell` to `powershell` on each hook written for PowerShell, and only then installs Git Bash. If she installs Git Bash first, the PowerShell hooks can stop blocking.